GitHub MCP is recommended by the claude-automation-recommender skill, part of the Claude Code Setup plugin, for GitHub-hosted repositories that need issue or PR (pull request) integration. The skill recognizes such a repository by a `.git` directory with a GitHub remote, and it lists issue-driven development, PR workflows, GitHub Actions and release management as reasons to suggest this Model Context Protocol server. With it connected, the skill says Claude can create issues, review PRs, check workflow runs and manage releases. Repositories hosted on GitLab get GitLab MCP instead.